**When the information is in a picture**

A research paper or report often mixes written paragraphs with figures. If such a file goes to the Claude API as a base64 PDF with citations enabled, the figures are still processed along with the rest of the document. An application should not expect a reference to an image, however, because currently only text content is citable. This limit belongs to the Claude API's citations feature for PDF documents.